**Q: What exactly counts as a "pass" when comparing Claude latency setups? I timed the current setup last week, so can I leave it out?**

Keep it in. In a measured latency search for a Claude API workload, a **pass** runs a set of configurations over the same tasks, interleaved, and the baseline is always among them. The baseline is your current setup, and a configuration is one combination of model, effort and thinking. A set of runs that omits the baseline and leans on last week's timings does not meet that definition.

A **full pass** is one that covers the whole eval, less any tasks that have been set aside.